Satellite weather maps go into a sailing-forecast assistant built on Claude, and small web widgets come out. The developer recorded both in the eval data, yet his report shows neither maps nor widgets nor any preview button, only links to conversation files.

He is looking at the lite report of the `/claude-api hillclimb` workflow. Unlike the full viewer, it renders no input attachments (on `results.jsonl` rows), no output attachments (on trace turns) and no fenced `html`, `svg` or `json` blocks. It links each trace file, the verbatim conversation for one case and rep. He and the analyzer, which reads transcripts between rounds to propose changes, open the files directly from each `ref`:

```json
"attachments": [{"kind":"image","ref":"baseline/inputs/case_9.png","alt":"pressure map"}]
```

The entries are still worth writing, and every `ref` should stay relative to the flow root, the directory containing `baseline/`.